Priya, a backend developer at a tutoring startup, was adding live video sessions to a Linux service. Her first instinct was to open the package manager and install the graphics toolkit that the video library seemed to need, as she did for every other dependency.

For the Zoom Video SDK on Linux, that is the wrong move. The Qt5 dependencies troubleshooting guide, part of the video-sdk skill in the partner-built Zoom plugin in Anthropic's knowledge-work-plugins GitHub repository, warns that the Zoom SDK requires "specific Qt5 libraries bundled with the SDK" and says: "Do NOT install system Qt5." System Qt5 here means a Qt5 installed on the machine itself, apart from the SDK. Priya should use the copies that ship in the SDK samples instead:

```bash
cp -r samples/qt_libs/Qt/lib/* lib/zoom_video_sdk/
```

The guide names a conflict between system Qt5 and SDK Qt5 as the cause of the error "version `Qt_5.15' not found".